Work backward from the destination to pick the right beta helper and the right Model Context Protocol (MCP) client call in the Anthropic TypeScript SDK.

- To run tools with `anthropic.beta.messages.toolRunner()`, convert with `mcpTools()` what `listTools()` returned.
- To upload through `anthropic.files.upload()`, convert with `mcpResourceToFile()` what `readResource()` returned.
- To place a resource inside message content, apply `mcpResourceToContent()` to the `readResource()` result.
- To send a stored prompt with `anthropic.beta.messages.create()`, apply `mcpMessages()` to the messages from `getPrompt()`.

The upload case, using a connected MCP client named `mcpClient`, looks like this:

```typescript
const fileResource = await mcpClient.readResource({ uri: "file:///path/to/data.json" });
await anthropic.files.upload({ file: mcpResourceToFile(fileResource) });
```